Two colleagues at a travel startup disagree about the instructions their app sends to Claude. Mateo thinks his short version reads cleanly, while Hannah is sure her longer one produces better itinerary advice. They have each read a few replies, and neither will give way.

A prompt evaluation workflow, as taught in the Claude Academy course on Claude with Amazon Bedrock, settles this with measurement instead of subjective judgment. Nobody knows whether a drafted prompt is effective until it has been evaluated with an objective methodology, and that applies to both of their drafts.

To apply it, they collect sample traveler questions into an evaluation dataset, merge each question into each prompt, and send the results to Claude. A grader scores every response, typically from 1 to 10, and the scores are averaged per prompt. Mateo and Hannah then compare two numbers measured on the same questions.